Nobody on the launch channel for a museum-gift-shop product describer has heard whether Anthropic approved the app. The CTO checks her own inbox, but it was a backend engineer, now on vacation, who pressed the final button.

With a Linked billing app in the Claude Platform OAuth beta, the notice follows the person who acted. Anthropic usually emails the outcome of the publishing review to whoever published the app. For a later change to a live app, such as a new name or homepage, the email usually goes to the person who saved that change.

Since the email is usual and not guaranteed, the team shouldn't depend on it alone. The publishing result also appears on the app's page in the Claude Console, and the OAuth apps page lists the status: **In review**, **Active**, or **Not approved**.